**How do we switch on centralized management for Claude Enterprise, and can we back out if we get it wrong?**

You can't back out, because setup can't be undone. For that reason Anthropic advises identifying your parent organization admins before you begin. Centralized management gives the parent organization, which represents your company across its Claude organizations, one console for company-wide settings. To start, an admin of any organization under the parent goes to admin.claude.com and proposes the parent organization admins. The admins of the other organizations then review and approve the proposal, and setup completes with the last approval. Anthropic announced the feature as generally available on November 5, 2026.